**Q: New to the Claude API here. Someone told me that adding a "keep answers short" limit to the prompt is free money. True?**

It can save money, but it isn't free. A brevity cap, meaning a prompt instruction that limits reply length, lowers cost by producing shorter replies. Your users receive those shorter replies, so the saving is a tradeoff against reply quality.

To judge it, measure the median reply length before and after the cap and put that change next to the cost saving. Whoever owns the product can then decide whether the shorter answers are acceptable. Reporting only the lower cost hides the change that produced it.